**Auto permission mode reaches the Python Agent SDK**

Parity on auto permission mode with the TypeScript SDK and with CLI v2.1.90+ was the purpose of a type change in version 0.1.57 of the Claude Agent SDK for Python. From that release, Python code annotated with the SDK's permission mode type could use the auto mode as a recognized value. The value is the string `"auto"`, and the type that gained it is `PermissionMode`.